The `/legal-hold` skill in Anthropic's `litigation-legal` plugin has Claude research the applicable preservation rule before a hold is issued. Claude identifies the jurisdiction and the source of the duty, whether common law, a rule of civil procedure, a regulatory obligation or a contract. It then confirms the operative trigger standard, scope standard and sanctions exposure, cites primary sources, and flags the forum it relies on. If uncertain, it is to say so and get outside-counsel sign-off before issuing.